**Q: Am I right that Canopy's Kanban test expects four columns and checks that a dragged card keeps its new status after a reload?**

Yes on both counts. Scenario 3 of the final integration test in prompts/canopy/BUILD_PLAN.md, the spec for the Canopy project management app in the archived anthropics/riv2025-long-horizon-coding-agent-demo repository, opens a project with an active sprint and verifies the Board view's columns: To Do, In Progress, In Review and Done. The tester next creates an issue directly from the board using the + in a column header. That is followed by dragging an issue from To Do to In Progress, checking that the drag animation is smooth, and refreshing the page to confirm that the status change persists.